When Claude for Excel, PowerPoint, Word or Outlook offers a sign-in for an open MCP server that has no authentication, the server can't complete it. On third-party platform deployments, this comes from an `mcp_servers` entry with neither `headers` nor `discover`, since an entry lacking `headers` is treated as an OAuth server by default. The fix is to turn the sign-in off explicitly by adding `"discover": false`:

```json
[
  { "url": "https://docs.example.com/mcp", "discover": false }
]
```